**Adding one `user` message versus sending everything**

Appending only a `user` message is the single tokenless recovery move that avoids resending history on a message thread. Anything else, when a Claude turn is unfinished and lacks a usable resumption token, takes a new create request holding the entire conversation. The short route can also fail: a `thread_not_found` error on it means falling back to that same create request with all messages included. This is the message thread rule of Resumable Messages, a Claude Platform beta.